A bookkeeping app has a Claude agent that tidies up ledger exports. The job never needs the internet, so the developer has added "do not browse" to the system prompt. She would prefer a real configuration switch.

Claude Managed Agents (beta) lets her disable the two web tools, `web_fetch` and `web_search`, in the agent toolset. In the PHP SDK (1.0.0 or later), each tool has its own config class, and both go in the toolset's `configs` array of per-tool settings with `enabled: false`:

```php
use Anthropic\Beta\Agents\BetaManagedAgentsAgentToolset20260401Params;
use Anthropic\Beta\Agents\BetaManagedAgentsWebFetchToolConfigParams;
use Anthropic\Beta\Agents\BetaManagedAgentsWebSearchToolConfigParams;

$agent = $client->beta->agents->create(
    name: 'Ledger Cleaner',
    model: 'claude-opus-5-6',
    tools: [
        BetaManagedAgentsAgentToolset20260401Params::with(
            configs: [
                BetaManagedAgentsWebFetchToolConfigParams::with(enabled: false),
                BetaManagedAgentsWebSearchToolConfigParams::with(enabled: false),
            ],
        ),
    ],
);
```

One entry covers fetching and the other covers searching, so she includes both to switch off both tools.